A freelance backend developer tries a different model in Claude Code for one tricky bug. The next morning she notices that her new session starts on that model too, and she wonders what happened.

Claude Code 2.1.153 changed the `/model` command so that it saves the selection as the default for new sessions, matching how the IDE behaves. To switch models for the current session only, she presses `s` in the model picker.

The change also affects custom shortcuts, because the picker's `d` action was replaced by `s`. Anyone who customized the old keybinding needs to rename it in keybindings.json:

```
old name: modelPicker:setAsDefault
new name: modelPicker:thisSessionOnly
```

This reversed the arrangement from version 2.1.144, where `/model` changed only the current session and `d` set a default for new sessions.